**Removing borders, animation and color-only signals from Claude Code**

Box borders, animated spinners, repeated redraws and color-only cues are parts of a visual terminal interface that Claude Code can drop. In their place it writes plain, linear text: spinners become static text, unchanged content stays as printed, and the chrome uses no box-drawing characters. The feature that does this is screen reader mode. It doesn't start automatically when a screen reader is running, so turn it on with the `--ax-screen-reader` flag, `CLAUDE_AX_SCREEN_READER=1`, or `"axScreenReader": true` in your user settings file.